**Q: I'm new to Anthropic's Terraform provider and keep seeing `anthropic_beta_memory` in the resource list. What does it actually manage?**

It manages a single memory, which is a text document stored at a path inside a memory store. A runbook note saved at `/runbooks/flaky-jobs.md` in one store would be one `anthropic_beta_memory` resource.

The resource belongs to the Anthropic Terraform provider, whose code lives in the GitHub repository anthropics/terraform-provider-anthropic and which manages an Anthropic organization and its Claude Managed Agents resources as code. The provider is in public beta. Anthropic warns that continued development may bring breaking changes that require updates to your configuration, so expect that a memory definition written today might need edits later.